Successful enterprise rollouts of Claude Code tend to look alike in three areas, according to Anthropic: how the tool is configured, what tooling surrounds it, and how the organization is structured. Anthropic made this point in an article dated May 14, 2026, part of a new series written for engineering organizations working at enterprise scale. The series is called "Claude Code at scale," and the article's title is "How Claude Code works in large codebases: Best practices and where to start."